Hoping for faster replies in Tokyo, a developer on a train-timetable assistant considers placing the bucket for Claude's safety data in `ap-northeast-1`. If it doesn't help, he figures he'll move it afterward.

Neither assumption holds for customer-owned storage, part of Enterprise Frontier Safeguards (EFS, in beta) on Claude Platform. The bucket's region determines where the cloud provider stores the bucket's objects. It doesn't change where model inference runs or where Anthropic processes the data. A bucket's region also can't be changed later.

His region is supported, though. The Amazon S3 bucket and its KMS key must be created in one of these seven AWS regions:

* `us-east-1` (recommended)
* `us-east-2`
* `us-west-2`
* `eu-central-1`
* `eu-west-1`
* `ap-northeast-1`
* `ap-southeast-2`

He should create everything in the region entered in the **Connect storage** dialog, even if the setup file's header names another one.